A market-research startup shows customers what each report consumed. Its agent runs on Claude Managed Agents, and the first version of the cost screen displays "$250" for a short job. The developer had printed the amount with a dollar sign in front.

The session's `usage` object is the right place to read from. It is cumulative and contains token counts, `server_tool_use` (web search and web fetch request counts), `list_cost` and `active_seconds`.

The mistake is in the unit. `list_cost` is consumption priced at public list rates, shaped as `{amount, currency}`, and `amount` is an integer string in minor units, meaning cents. An amount of `"250"` is $2.50. In TypeScript, with `session` holding the fetched session:

```ts
const dollars = Number(session.usage.list_cost.amount) / 100;
```

Because the figures are cumulative, adding up repeated readings would overcount.